**`approved_refunds`: an approval store for a Claude tool (Python)**

`approved_refunds` is the store that gates the example `issue_refund` tool for async tool use on the Claude API. Only the approval system fills it. The tool takes just a refund ID, fails when the ID is absent, and otherwise pays once with the amount and payee from your record.

```python
# Your approval system fills this store. Nothing in the conversation can write to it.
approved_refunds: set[str] = set()


def issue_refund(refund_id: str) -> dict[str, str]:
    if refund_id not in approved_refunds:
        return {
            "status": "failed",
            "content": f"Refund {refund_id} has no approval on record. Nothing was paid.",
        }
    # Pay each refund only once, using your own record's amount and payee.
    return {"status": "completed", "content": f"Refund {refund_id} is paid."}
```

Your loop places `status` and `content` in the call's `tool_result` block.